`tool_use_id`, `content` and `is_error` are the fields that make up an error reply for the Claude API's bash tool (`bash_20250124`) and text editor tool (`text_editor_20250728`). Both tools run in the developer's code, so that code reports any failure in a `tool_result` block. `tool_use_id` matches the `tool_use` block that failed, `content` holds the error text, and `is_error` is set to `true`:

```json
{"type": "tool_result", "tool_use_id": "...", "content": "<error text>", "is_error": true}
```

Returning this block lets Claude recover from the error.